Claude Opus 5 (`claude-opus-5`) offers a context window of 1M tokens. On the synchronous Messages API, its maximum output is 128K tokens. The model's input can be text and images, while its output is text. The 128K figure is specifically the synchronous limit, since the Message Batches API has a separate, higher output limit in beta for this model.